`@anthropic-ai/sdk/helpers/beta/zod` and `@anthropic-ai/sdk/helpers/beta/json-schema` are the two import paths for tool helpers in the Anthropic TypeScript SDK. The first exports `betaZodTool`, which is used together with `z` from `zod` (3.25.0 or higher). The second exports `betaTool`. Both helpers define tools for the beta tool runner, which executes tools when Claude calls them. The `Anthropic` client is imported from the package root.

```typescript
import Anthropic from "@anthropic-ai/sdk";
import { betaZodTool } from "@anthropic-ai/sdk/helpers/beta/zod";
import { z } from "zod";
import { betaTool } from "@anthropic-ai/sdk/helpers/beta/json-schema";
```